**Claude's answer is cut off on hard requests with thinking**

A Claude API response ends before the answer is complete, although the output limit would comfortably hold the answer's text. Thinking draws on that same limit, and a difficult request can use enough of it to leave the answer short of room. Decide whether the task called for that reasoning. If so, give it a larger `max_tokens` value. If not, reduce effort. The sign that confirms this diagnosis is a `stop_reason` equal to `max_tokens`.